A weather-station dashboard written in Rust reads its settings from its own config file. Its maintainer wants the Google Cloud project and the Claude workspace to come from that file, whatever the host's environment says.

The dashboard calls Claude Models on Google Cloud (Anthropic managed), Anthropic's Claude API reached through a Google Cloud project, and its SDK clients are in beta. Values given at construction win over environment variables. In Rust, they are methods on a builder that starts from the environment:

```rust
let builder = google_cloud::ClientBuilder::from_env()
    .project("station-dashboard")
    .workspace_id("wrkspc_...");
```

Two other SDKs offer the same override under different names. Java chains `.project()` and `.workspaceId()` onto `GoogleCloudBackend.builder().fromEnv()`. C# sets `Project` and `WorkspaceId` on `GoogleCloudClientOptions`. In every language the workspace ID is the value that starts with `wrkspc_`.